**Finding the shell command to execute in a Claude API response**

When a response from `claude-opus-5-6` stops with the reason `tool_use`, the model is waiting for the application to do something. An abridged JSON response shows where to look:

```json
{
  "model": "claude-opus-5-6",
  "stop_reason": "tool_use",
  "role": "assistant",
  "content": [
    {
      "type": "tool_use",
      "id": "toolu_01A09q90qw90lq917835lq9",
      "name": "bash",
      "input": {"command": "ls *.py"}
    }
  ]
}
```

The string at `input.command`, here `ls *.py`, is what the application executes in its own bash session. The block also carries an `id`, and `"name": "bash"` marks it as a call to the bash tool, `bash_20250124`.